`GiveUpControlRemoteCamera()` is the `IMeetingCameraHelper` method that releases control of a remote participant's camera in the Zoom Meeting SDK. An app calls it once it has finished controlling that camera, on the helper that it obtained for the user and used for panning, tilting and zooming. The Windows Meeting SDK guide in the partner-built Zoom plugin (anthropics/knowledge-work-plugins) shows the call with no arguments:

```cpp
// When done controlling
cameraHelper->GiveUpControlRemoteCamera();
```